# Questions admins ask about spend on a Claude apps gateway

**Who is spending the most this week?**
Call the gateway's `/effective` admin endpoint with `sort=spend_desc`, which lists top spenders first. The sort needs exactly one `period[]` value:

```http
GET /v1/organizations/spend_limits/effective?sort=spend_desc&period[]=weekly
```

**Who changed a cap, and what was it before?**
`GET /v1/organizations/spend_limits/audit` serves the mutation trail for spend limits. It shows who changed which cap, includes before/after snapshots, and starts with the newest change.

**How do we start logging what each team spends?**
Upgrade every gateway replica and developers' machines to Claude Code v2.1.327 or later. Then give `billing_group_tag` a short label in the `admin:` block of `gateway.yaml` and redeploy:

```yaml
admin:
  billing_group_tag: team
```

Developers sign in again with `/login` or wait for their sign-ins to renew, and their `attributionProject` setting names a group that your identity provider sends for them.

**Where does the label go, and does adding it change anything else?**
The label stays between Claude Code and the gateway. One side effect applies when this is the first `admin:` block in `gateway.yaml`: spend tracking turns on at the redeploy, and developers see their spend in `/usage`.

**Can the gateway assign the group, so developers don't set it themselves?**
Yes. Serve the `attributionProject` key in a gateway policy. Creating a policy for this carries a risk, because the new policy can replace a developer's current policy or endpoint-managed settings.